**Q: The ip-legal practice profile lives under a config folder, so it's basically a settings file the plugin fills from my interview answers, isn't it?**

Not in the way the plugin frames it. The `cold-start-interview` skill in Anthropic's ip-legal plugin (claude-for-legal repository) calls the profile a document about the user's practice that they will read and edit, and says "it is not a config file." It therefore tells Claude to use the user's own words where it can. The interview answers aren't the only input either. Before writing, Claude is told to re-read the documents shared in Part 3 of the interview (portfolio, templates, playbook, open-source policy) instead of relying on memory from earlier in the conversation.